An IT analyst, Hye-jin, is designing a database table that records what each role may do and where. She needs to settle the columns before writing the import job.

The records come from List Compliance Role Permissions in the Claude API (`GET /v1/compliance/organizations/{org_uuid}/roles/{role_id}/permissions`). Every permission object in the response's `data` array has three string fields:

- `action` is the action permitted on the resource.
- `resource_id` is the identifier of the resource that the permission applies to.
- `resource_type` is the type of that resource.

Three text columns therefore hold a complete permission. The object's fields do not include the role itself, so Hye-jin adds a fourth column and fills it with the `role_id` that she put in the request path.